**A subagent's report came back in Claude Code with a security warning at the top. What happened, and why wasn't it just withheld?**

In auto mode, a classifier model reviews a finished subagent's work and final report before the parent session reads the report (agent team teammates excepted). That review doesn't withhold the report. If the classifier flags the work or the report, or a separate API safety check refuses the review, the report is still delivered with a security warning prepended.

There's a different message for a different situation. When the classifier is unavailable for the review, the report arrives with a note to verify the subagent's work before acting on it.